Regular input, cache writes, cache reads and output are counted separately in Claude API usage, as `input_tokens`, `cache_creation_input_tokens`, `cache_read_input_tokens` and `output_tokens`. Seeing the four values for one request, then for an identical repeat of it, shows whether prompt caching served the repeat. Printing that full set for both requests is the reporting job of a cache probe, the scratch script used when a project has no usage history to read.